**Q: When a test failed in the Claude Code Migration Kit's Rust port of tinyexpr, how did they tell whether the test or the port was wrong?**

A: They checked the referee first. Run 2 (2026-06-11) had one failing test, `test_syntax`, an error-position mismatch of the exact gap class the feasibility report had predicted. The C binary confirmed all 14 expected error positions, which exonerated the translated test. The divergence was then traced to two bugs in the port. The second was an identifier-start mismatch: the port accepted `_` where C's `isalpha()` rejects it. The example row in §2 of the kit's rulebook cites this case. The run notes attribute both bugs to one root cause, a silent rulebook gap.